`tool_use.input.command` tells an application which operation Claude wants from the Claude API's text editor tool (`text_editor_20250728`). It has four possible values: `view`, `create`, `str_replace` and `insert`. The `view` command is the one for reading. It comes with a `path` and may also include `view_range`, which is optional. The application answers a `view` call by returning the contents of the file or a listing of the directory.